# Acceptance checklist for a Claude in Chrome export

Use these checks before approving a job that collects Claude in Chrome conversations through the Compliance API (Claude Enterprise organizations only). Claude in Chrome is a browser extension where users talk to Claude in a side panel, and that panel exists in more than one version.

**Does the job read local sessions?** The classic side panel is the version that runs conversations on the user's machine. Its conversations, and those started by scheduled shortcuts (saved prompts that run on a schedule), come from `/v1/compliance/apps/sessions/local` with `product_surface` equal to `claude_in_chrome`. Expect no capture while the organization has HIPAA readiness enabled or while zero data retention (ZDR) applies to those sessions.

**Does it read every `cowork_remote` session?** A side panel conversation may have run as a Cowork session in the cloud. The remote session endpoints return it as `cowork_remote`.

**Does it read every chat?** A side panel conversation may also be a chat in the unified Claude experience, returned by the chat endpoints. Neither remote sessions nor chats have a field that ties them to the extension, so the job cannot narrow these two sets and an organization may have all three kinds.

**Does it keep records that look alike?** Reject any step that drops a chat because a similar remote session exists, or the reverse. A chat can continue in a remote session, and either can contain material missing from the other.

**Does it recur?** A one-time pull fails this check. Retention may remove conversations first, and after a user deletes a remote session or a chat, its message content is no longer returned. Captured local sessions are the exception to user deletion: they remain when the conversation or its scheduled shortcut is deleted.